# Timeline of an Ad in QuickDesign's Deploy Meta

Deploy Meta is the `quickdesign meta …` command group of `@quickdesign/cli`, a wrapper around the `/api/deploy-meta/*` routes of QuickDesign's BFF backend. An ad's life touches both of its halves, publishing designs as Meta ads and analyzing the user's own Meta performance.

**Stage 1: the job starts.** `quickdesign meta publish` starts a job made of tasks. Passing `--wait` tracks it inline, and a separate command tracks it by job id:

```bash
quickdesign meta publish-status <jobId> --watch --human
```

**Stage 2: tasks advance.** A task begins as `pending`, then moves to `uploading_media`, `creating_adset` and `creating_ad`. It ends as `completed` or `failed`, and a failed task has an `error_message`.

**Stage 3: the job ends.** It is terminal when `completed_tasks + failed_tasks === total_tasks`.

**Stage 4: the user activates.** Everything was created with status=PAUSED, so delivery and spending begin only after the user activates the campaign in Meta Ads Manager.

**Stage 5: creatives are graded.** `quickdesign meta radar --account act_X` places each creative in one of four categories, and the QuickDesign skill attaches a recommendation to each. A `winner` combines a high grade with meaningful spend, and the advice is to scale its budget. A `high_potential` creative grades high on low spend, so more budget should be pushed to test it. An `iteration_candidate` has middling metrics and calls for reworking the creative with a new hook or visual. An `underperformer` has a low grade, and the recommendation is to pause or kill it and reallocate.